**Started my MCP Python SDK server with Streamable HTTP. Terminal says `http://127.0.0.1:8000`. Is that the full URL, and can a teammate use it?**

It is almost the full URL. Add `/mcp`, the default path in the MCP Python SDK. The `8000` is the SDK's default port, and `127.0.0.1` is your own computer, also called `localhost`. Put together, the server's URL is `http://localhost:8000/mcp`. A teammate can't use that address from their machine, because only programs running on the same computer as the server can reach it. Claude Code on your computer can connect to it; for other people, the server has to be hosted at a public HTTPS URL.